Hana, a data analyst, wants to measure how often reviewers disagree with the agent's suggestion. In her team's prototype, the saved record shows only the final verdict, with no hint of who made it or what the agent had proposed.

The Claude Cookbook's MongoDB Atlas fraud-review agent, running on Claude Managed Agents, keeps both pieces. After the agent calls `escalate` to hand a case to a person, it receives the human's decision. Its system prompt tells it to then call `record_decision` with that decision, `escalated=true`, and `recommended_decision` set to its own earlier recommendation.

The Python handler in the host application derives the reviewer label from the tool input `inp`:

```python
reviewed_by="human" if inp.get("escalated") else "agent",
```

An escalated case is stored with `reviewed_by` set to "human", and any other case gets "agent". The `escalated_to_human` audit event holds both `human_decision` and `recommended_decision`, which gives Hana the pair to compare.